# How to create the Elasticsearch index for Contextual BM25 in Python

Contextual BM25 is keyword search over both a document chunk and a short context written for that chunk. BM25 itself is a probabilistic keyword ranking function. The Claude Cookbook guide "Enhancing RAG with contextual retrieval" (published September 13, 2024) wraps the technique in a Python class, `ElasticsearchBM25`. Elasticsearch must be running locally before you use it.

1. Import `Elasticsearch` from `elasticsearch` and `bulk` from `elasticsearch.helpers`; the second import serves the loading step later.
2. Connect to `http://localhost:9200`. The index name defaults to `"contextual_bm25_index"`, and the constructor creates the index.
3. In the settings, choose the `english` analyzer and `BM25` similarity as defaults, and disable the query cache.
4. Map the two searchable fields as `text` with the `english` analyzer, and give the three identifier fields `"index": False`.
5. Create the index only when it is missing. Hand `settings` and `mappings` to the client as separate keyword arguments, with no `body=` parameter. The class's search call follows the same convention.

```python
from elasticsearch import Elasticsearch
from elasticsearch.helpers import bulk

class ElasticsearchBM25:
    def __init__(self, index_name: str = "contextual_bm25_index"):
        self.es_client = Elasticsearch("http://localhost:9200")
        self.index_name = index_name
        self.create_index()

    def create_index(self):
        index_settings = {
            "settings": {
                "analysis": {"analyzer": {"default": {"type": "english"}}},
                "similarity": {"default": {"type": "BM25"}},
                "index.queries.cache.enabled": False,
            },
            "mappings": {
                "properties": {
                    "content": {"type": "text", "analyzer": "english"},
                    "contextualized_content": {"type": "text", "analyzer": "english"},
                    "doc_id": {"type": "keyword", "index": False},
                    "chunk_id": {"type": "keyword", "index": False},
                    "original_index": {"type": "integer", "index": False},
                }
            },
        }
        if not self.es_client.indices.exists(index=self.index_name):
            self.es_client.indices.create(
                index=self.index_name,
                settings=index_settings["settings"],
                mappings=index_settings["mappings"],
            )
```

Check the field types when you adapt the class: `doc_id` and `chunk_id` are `keyword` fields, whereas `original_index` is an `integer`. Only `content` and `contextualized_content` are meant for keyword matching.